Step 11 of `rfq-to-quote`, a skill in Anthropic's Claude for Manufacturing plugin, delivers two delimited documents in the form the `quote-build` skill emits them:

```
=== CUSTOMER QUOTE — SENDABLE ===
=== END ===

=== INTERNAL COST SHEET — NOT FOR CUSTOMER ===
=== END ===
```

The first block is the customer quote and the second is the internal cost sheet. The outbound check is run on the customer quote. Step 11 holds Gate 4, the last of the skill's four approval gates, where the estimator reviews the quote and releases it.